**Q: I assumed `/guide` in Abo Fles prints a full to-do list for the session. Is that what it does?**

Not quite: it gives a single line. The Claude marketplace listing for the Abo Fles plugin describes `/guide` as answering what to do next with one prioritised line. That line is drawn from three inputs: the ledger, the memo (the plugin includes a work memo) and the context size. The things it covers include an open FAIL, an unasked question, owner decisions and open items, escalation, old saved items and background agents. FAIL is one of the two verdicts, alongside PASS, that the plugin's reviewer agents and its approver agent return with evidence.